**Deciding whether a Claude agent needs another round of tools**

After each Claude API response, an agent written by hand in Python has one decision to make: run tools and call the API again, or stop. Another round consists of executing whatever tools were requested, recording their results in the conversation history, and sending a new request so that Claude can carry on. The field that settles the decision is `stop_reason`. The value `"tool_use"` means go around again, and every other value, `"end_turn"` for example, means leave the loop. In the Anthropic Python SDK the rule fits on one line:

```python
while response.stop_reason == "tool_use":
```